An app registration in Microsoft Entra for Claude Desktop on third-party (3P) takes the redirect URI `http://127.0.0.1/callback` when users sign in through the system browser. At other identity providers, the URI to register carries a port and has the form `http://127.0.0.1:<port>/callback`. Both are loopback addresses that receive the sign-in callback on the user's device. This registration belongs to the `browser` value of `inferenceIdpAuthFlow`, the sign-in flow key introduced in version 2.7032.0.